The ServiceNow SDK plugin in the Claude marketplace is aimed at developers. Its listing states that it "Helps developers build, extend, and manage ServiceNow applications, workflows, and agents using the ServiceNow SDK." That description names three activities (building, extending, and managing) and three kinds of things that they apply to: applications, workflows, and agents on ServiceNow.